**The six join keys compared**

The data-consolidate skill in the Claude for Manufacturing plugin organizes its consolidated dataset around six join keys. A join key is an identifier that should be common across a plant's systems. The skill's `join-keys.md` reference gives each one a set of things it links and a source of truth, meaning the system that serves as the reference for that key.

| Join key | What it links | Source of truth |
|---|---|---|
| Part number | Product, production, quality, purchasing | ERP item master (NetSuite or Infor M3) |
| Production work order number | Production run, output, quality results, cost | The ERP; Infor M3 calls it the manufacturing order number |
| Sales order number | Customer commitment, production, shipping | The ERP; Infor M3 calls it the customer order number |
| Supplier ID / vendor number | Purchase orders, incoming material, supplier quality | The ERP |
| Lot / batch number | Material, parts made from it, customers who received them | MES or quality export |
| Asset ID | Machine, downtime, maintenance history | CMMS connector or maintenance export |

Four keys answer to the ERP (enterprise resource planning system). The other two answer to systems outside it: lots to the MES (manufacturing execution system) or quality export, and assets to the CMMS (computerized maintenance management system) connector or maintenance export.

One name in the table needs care. Maintenance systems also call their repair tickets "work orders." A production work order and a maintenance work order are different records with different numbering, and joining one to the other produces nonsense. The skill therefore instructs Claude to write "production work order" or "maintenance work order" in both output and column names, and never a bare "work order" or "WO."